**Q: Got a Claude Code retention sweep event with no deletion numbers on it. Bug?**

Check the `result` attribute first. The `claude_code.retention_sweep` OpenTelemetry event (Claude Code v2.1.227 or later) reports on the cleanup that deletes transcripts and other data older than `cleanupPeriodDays`, and `result` takes one of two values.

With `"complete"`, the sweep ran and the event includes its counts, such as `transcripts_deleted`. With `"skipped"`, Claude Code could not safely work out which retention period applied, so it paused the sweep, and the event has no counts by design. A skipped event includes `skip_reason`, which explains the pause. That attribute appears only when `result` is `"skipped"`, so complete events never have it.